The **Add a connector** dialog in Claude Tag lists the services for which Claude can hold a credential of its own and act from Slack channels. It is not a list of the connectors that your organization or its members have set up on claude.ai. The reason is that a Claude Tag connector authenticates the agent, not a person. A connector on someone's personal claude.ai account therefore doesn't appear in the dialog, although personal connectors keep working in DMs.